**Annotated command: Claude Haiku 4.5 thinking between tool calls from the terminal**

Claude Haiku 4.5 (`claude-haiku-4-5-20251001`) thinks only through manual extended thinking, the mode with a `budget_tokens` target. To let it think between tool calls, a feature called interleaved thinking, a Claude API request needs a beta header. This `ant` CLI command sends one:

```bash
ant beta:messages create --beta interleaved-thinking-2025-05-14 <<'YAML'
model: claude-haiku-4-5-20251001
max_tokens: 16000
thinking:
  type: enabled
  budget_tokens: 20000
tools:
  - name: database_query
    description: Query the product database.
    input_schema:
      type: object
      properties:
        query:
          type: string
          description: The database query.
      required:
        - query
messages:
  - role: user
    content: "Which product sold the most units last month?"
YAML
```

**`ant beta:messages create`** is the beta form of the command, used here in place of `ant messages create`.

**`--beta interleaved-thinking-2025-05-14`** attaches the header. With manual extended thinking it works on four models: Claude Haiku 4.5, Claude Sonnet 4.6, Claude Opus 4.5 and Claude Sonnet 4.5. It is deprecated on Claude Sonnet 4.6. Claude Opus 4.5 is itself deprecated on Anthropic-operated platforms, and Claude Sonnet 4.5 is retired except on Amazon Bedrock (`bedrock-runtime`).

**`<<'YAML'`** opens a heredoc that carries the request body: `model`, `max_tokens`, `thinking`, `tools` and `messages`.

**`budget_tokens: 20000`** is larger than `max_tokens: 16000`, and interleaving is what permits it. The budget covers all the thinking blocks of one assistant turn, which is an entire tool-use loop. If you delete the `--beta` flag, lower the budget below 16000, because without interleaved thinking `budget_tokens` must be less than `max_tokens`.